Priya maintains a small Model Context Protocol (MCP) server for her team's internal tooling. She learned it by copying snippets from blog posts, and she now wants a structured way to go past the basics instead of searching for answers one at a time.

Claude Academy has a course that matches this goal, titled "Model Context Protocol: Advanced Topics". It is divided into three parts. The first, "Core MCP features", deals with sampling, notifications and roots. The second, "Transports and communication", covers JSON message types and the STDIO and StreamableHTTP transports. The third, "Assessment and next steps", holds the quiz and the completion badge.

To work through it, Priya opens the Courses area of Claude Academy, picks "Model Context Protocol: Advanced Topics", and follows the three parts in their listed order.